**We call Claude through Amazon Bedrock, so the Claude Opus 5.6 retention requirement is only a concern for direct Claude API users, right?**

That assumption is mistaken. Claude Opus 5.6 requires 30-day data retention, except for organizations eligible to use it with zero data retention, and the requirement extends to cloud platforms. On those platforms you might have to turn data retention on.

Amazon Bedrock has one more detail worth checking. If your account previously enabled retention for a different model, that retention can apply to Claude Opus 5.6 as well. Before switching, review how data retention works on Amazon Bedrock, including who is able to use Claude Opus 5.6 in AWS GovCloud (US).